**I've been a backend developer for years, so I assume that if I publish something with the Tiniest Cloud plugin for Claude I'll still have to provision my own server and wire up authentication and a database myself. Right?**

Not according to the plugin's listing in the Claude marketplace, which says there is no server to set up. It states that every app, website, dashboard or report you put online through Tiniest Cloud comes with six things already built in: sign-in, a database, realtime, push notifications, scheduled jobs and AI. Going by that description, the authentication and database pieces you mention are part of what each project gets from the start.